The prebuilt workers for Claude Managed Agents self-hosted sandboxes, available through the `ant` CLI and the Python, TypeScript and Go SDKs, claim sessions from an environment's work queue so that tool calls run on infrastructure you operate. Their release status is beta, and no model is exempt from it. A worker serving an agent on `claude-opus-5-6` is in beta just as one serving an agent on `claude-haiku-4-5-20251001` is. Using them requires the `managed-agents-2026-04-01` beta header.